**Q: I've been begging Claude in the prompt to "reply in JSON only." Is there a proper way to make Claude Code's CLI return data in a shape I define?**

There is. Combine `--output-format json` with `--json-schema` and a JSON Schema definition describing the shape you want. This `claude -p` command returns function names as an array of strings:

```bash
claude -p "Extract the main function names from auth.py" \
  --output-format json \
  --json-schema '{"type":"object","properties":{"functions":{"type":"array","items":{"type":"string"}}},"required":["functions"]}'
```

The response includes request metadata such as the session ID and usage, and the schema-conforming data sits in the `structured_output` field. That field is absent if the run ends without valid structured output, so confirm it exists before your script reads it.